**How can a model hit the token limit on a yes-or-no question? It's happening to me on Claude Fable 5.2.**

The answer is short, but the reasoning ahead of it may not be. Thinking tokens count toward `max_tokens`, so a Claude Fable 5.2 request with a small limit can spend it on a `thinking` block and stop with `stop_reason: "max_tokens"` before any text appears.

One group of requests is especially exposed: those that fit a tight limit on Claude Fable 5.1 only because a prompt line discouraged thinking. Such a line usually works on Claude Fable 5.1, but it doesn't keep Claude Fable 5.2 from thinking at `medium` effort and above. Raise `max_tokens` or lower the effort level.